`decided_by` is a required string on the selection record, which Anthropic's claude-for-manufacturing plugin writes when a buyer chooses among supplier bids. It holds the name the buyer gave, as given. Under the supplier-bid contract, the `supplier-quote-request` skill asks for that name rather than leaving the field blank. The contract's sample record fills it in this way:

```yaml
decided_by: "Dana Whitfield"
```